A student keeps her static website project at the top level of a USB stick, mounted on her Mac as `/Volumes/USB`. She wants Claude to wipe the `build` folder before every rebuild without a confirmation.

Claude Code resolves a relative target from the working directory, so `rm -rf build` there means `/Volumes/USB/build`. That path triggers the mounted drive prompt, a check on recursive `rm` commands aimed at mounted drives. She can start the session with the check off:

```bash
export CLAUDE_CODE_DISABLE_MOUNTED_DRIVE_RM_PROMPT=1
claude
```

In that session the prompt stops for a whole drive such as `/Volumes/USB` and for the other path shapes it covers, such as `/mnt/data` or `/run/media/alex/USB/build`. With `Bash(rm *)` allowed, Manual mode active, and `/Volumes/USB` as her working directory, `rm -rf build` runs with no prompt. Other checks, such as the one on her working directory itself, remain.